**Worst case, a stale repository name in my Claude Tag Bundle sync job just errors out, right?**

An error is the better outcome. The Claude Tag API (beta, Claude Enterprise organizations only) sometimes accepts a former repository or GitHub organization name, and that has two effects: the Bundle grants access to whatever took the name, and any renamed repository or GitHub organization you left out is removed.

Say `acme/api` became `acme/api-v1`, a different repository claimed `acme/api`, and the write access list has changed since, so the Bundle stores the new name. Your job sends its saved list to Update Bundle Repositories:

```json
["acme/api"]
```

The newcomer gets write access, and `acme/api-v1` drops off the list. Read the current lists with Get Bundle Repositories, which reports GitHub's current names, and merge before you send.